**How to receive EFS status change events by webhook on Claude Platform**

A platform that serves customers with Enterprise Frontier Safeguards (EFS) can be notified when a customer's status might have changed. The notification uses organization webhooks, which exist only on Claude Platform. An organization approved to offer EFS usually has no need to request access to them.

**Step 1: Subscribe.** There are two ways to do this. In the Claude Console, subscribe an organization webhook endpoint to **Program status updated**. With the API, include `user_profile.program_status_updated` in `enabled_events`. The Java and PHP SDKs name that field `enabledEvents`, and the C# and Go SDKs name it `EnabledEvents`.

**Step 2: Fetch the profile on every event.** The event's `data.user_profile_id` identifies a user profile. Retrieve that profile and act on its `programs.efs` value (`Programs.Efs` in C# and Go). The status you retrieve can be more recent than the event that prompted the request.

**Step 3: Interpret a 404.** If the retrieval returns a 404 error, the user profile has been deleted.

**Step 4: Respond to the status.** A `programs.efs.status` of `rejected` means the customer's traffic should be moved off EFS. The exception is a customer who gets zero data retention (ZDR) instead of EFS, for whom the rules for stopping ZDR apply.

**Step 5: Leave scheduled polling on.** Events shorten the delay before you notice a change, but they don't report every change. Continue to retrieve each customer's user profile on a schedule and read `programs.efs` there too.